Success criteria for Claude legal summarization can be drawn from a suggested set of six. The set consists of factual correctness, legal precision, conciseness, consistency, readability, and bias and fairness, with the last pair counting as one criterion. They are criteria that a developer might want to consider when assessing how well Claude summarizes legal documents, a task that often lacks objective metrics.